**Personal connectors in a Claude Tag channel**

Personal connectors are the tools you have set up in your own Claude account, such as your calendar, inbox, or issue tracker. Claude Tag can use them when a request you make in a channel needs them, where this is available to your organization. For example:

```
@Claude add Thursday's launch review to my calendar
```

Keep in mind that Claude's reply is visible to everyone in the channel, like any other reply.